**Q: Sometimes I steer Claude Code from my phone, and I also have scripts that use `-p`. If I change the effort in either place, will it overwrite the default I saved?**

Neither one changes it. An effort level, the control for how much Claude reasons, that you pick from the effort control on a phone or browser connected through Remote Control applies to that session only. The same holds when you set a level with `/effort` in a non-interactive `-p` run.

Saving a default happens in an interactive session on your machine. There, pressing `Enter` on `low`, `medium`, `high` or `xhigh` in the `/effort` slider or `/model` picker, or typing one of those levels after `/effort`, saves it for the model.